`client.Models.Get` and `client.Models.List` are the two methods in the `Models` group of the Anthropic Go SDK. `Get` takes a model ID string and an `anthropic.ModelGetParams` value, sends GET /v1/models/{model_id}, and returns `(*anthropic.ModelInfo, error)`. `List` takes an `anthropic.ModelListParams` value, sends GET /v1/models, and returns `(*pagination.Page[anthropic.ModelInfo], error)`.

```go
// Signatures
client.Models.Get(ctx context.Context, modelID string, query anthropic.ModelGetParams) (*anthropic.ModelInfo, error)
client.Models.List(ctx context.Context, params anthropic.ModelListParams) (*pagination.Page[anthropic.ModelInfo], error)
```